New to a codebase, a junior programmer has been asked to fix how other participants' video appears in a Linux GTK meeting app, and he cannot tell which file to open. The partner-built Zoom plugin (anthropics/knowledge-work-plugins) lays out the `videosdk-linux-gtk-quickstart` project, which builds a binary called `SkeletonDemo` in `src/bin/`. Its work is divided by file. `zoom_v-sdk_linux_bot.cpp` holds the main entry point and the GTK UI. `VideoRenderer` does the SDL2 video rendering, and `VideoDisplayBridge` is the bridge from the SDK to that renderer. `PreviewVideoHandler` deals with self video, while `RemoteVideoRawDataHandler` deals with remote video. Those four come as `.h` and `.cpp` pairs. For his task, `RemoteVideoRawDataHandler` is the file concerned with remote video.